# A note to a new teammate on reading our Claude eval report

Welcome. Our billing assistant runs on Claude, and its eval uses the `/claude-api build-eval` format. Here is how the report's layout traces back to choices in our files.

The section headers in the eval table come from the first tag on each `results.jsonl` row. Tags are an ordered list, and `tags[0]` is the grouping key, so it should be the cut we care about most. We chose topic, though task type or difficulty bucket would work the same way. A case tagged `["refunds", "hard", "spanish"]` appears under "refunds", with "hard" and "spanish" as chips beside the prompt in both the eval view and the transcript view.

You will not see the ticket IDs that the cases came from, nor the annotators' raw notes. Those are in `meta`, which is kept with the row and never displayed. When you add a field, ask whether someone needs it to understand the score. If so, make it a tag.

The number at the top is the headline metric. It is picked from the `metrics` list in `.claude/hillclimb/<flow>/_state.json`, which declares metric ids and labels: the first entry with `kind: "binary"` wins, and if none exists, the first entry does. The Summary tab, the lite report, the trajectory file and `--verify` all follow it. Please keep our format check, which passes on every case, below the correctness metric.

Next to each variant's case count is an error count. It reflects `errors.jsonl`, where one line stands for one failed attempt and gives its failure class and retry count, along with `model` and `usage` whenever the call completed.